`paused_reason.error.error` is a read-only attribute of the `anthropic_beta_deployment` resource in the Anthropic Terraform provider, and it holds the failed run's error. A deployment is a configured instance of an agent that can run autonomously. The attribute's variants include `session_resource_not_found_error`, `skill_not_found_error`, `unknown_error`, `vault_archived_error`, `vault_not_found_error` and `workspace_archived_error`, among others. On the resource's reference page, the nested schema for each of these six variants lists no fields. The provider is public beta software, so breaking changes may occur.